**Why entries at the end of Claude Code's memory index go missing**

When entries near the bottom of the auto memory index never seem to reach a Claude Code session, the file has probably grown past what loads. A session starts by reading either the first 200 lines or the first 25KB, stopping at the earlier of the two, and each read discards the remainder. The file subject to these read limits is `MEMORY.md`, the index that Claude writes for auto memory.